**Q: I thought phrases like "go beyond the basics" were just fluff. Do they do anything when I move a prompt to a current Claude model?**

They can help. When migrating prompts from earlier generations to current Claude models, framing an instruction with modifiers, meaning words that ask for more quality and detail, can improve what Claude produces. Take this bare request:

```text
Create an analytics dashboard
```

A stronger version adds modifiers about scope and depth:

```text
Create an analytics dashboard. Include as many relevant features and interactions as possible. Go beyond the basics to create a fully-featured implementation.
```

The task is identical in both prompts. The second one also tells Claude how rich and complete the result should be, which is the part the modifiers contribute.